"Distribute Requests Over Time" is one of the best practices in the Zoom plugin's rate-limits reference (Anthropic's knowledge-work-plugins repository). It warns that firing all Zoom API requests at once with `Promise.all` may hit the rate limit, and shows a loop that waits 100 ms between calls instead:

```javascript
// DON'T: Burst all requests at once
await Promise.all(users.map(u => updateUser(u)));  // May hit rate limit

// DO: Distribute over time
for (const user of users) {
  await updateUser(user);
  await sleep(100);  // 100ms between requests
}
```